A job that spans several codebases fits in one Claude Managed Agents (beta) session, because more than one GitHub repository can be attached to it. A job with 1,000 input files cannot mount each as its own attachment, though. The number 999 is the per-session ceiling on file resources, the entries of `type: "file"`.